Deleting the user profile of an Enterprise Frontier Safeguards (EFS) customer on Claude Platform isn't a signal for the customer to tear down their storage. If the customer wants to withdraw what they granted, the platform raises it with its Anthropic account team first. The things that the platform has the customer keep are the bucket, any key, and Anthropic's access to both.